A vice president who signs off on deal models asks whether an automated review would only catch cell-level mistakes. His concern is whether the statements hold together: does cash agree from one statement to another, and do balances carry correctly between periods?

The audit requested by the `debug-model` command, part of the financial-analysis plugin in Anthropic's anthropics/financial-services repository, covers that ground. It tells Claude to include "the full model-integrity checks (BS balance, cash tie-out, roll-forwards, model-type-specific bugs)." BS balance means that the balance sheet balances. A cash tie-out confirms that cash figures agree across the statements. Roll-forwards carry an opening balance through the period's movements to a closing balance. Model-type-specific bugs are errors peculiar to a given kind of model.

These checks are part of the command's instruction, so his team only has to supply the .xlsx model. The repository leaves verification of outputs to the user.